**Troubleshooting with the beta Models API (`GET /v1/models`)**

Each entry below is diagnosed by reading a model's object in the Claude API's beta List Models response.

**A model you once used is missing from the list.** It may have been retired. The default list holds `active` and `deprecated` models, so add `lifecycle[]=retired` to the query. The `lifecycle[]` parameter takes at most 3 of the stages `active`, `deprecated` and `retired`.

**A request with a running tool result returns 400.** Look at `capabilities.async_tools.supported`. Async tools are the `wait_20261101` tool, a `tool_result` with `status` set to `running`, and later results for the same tool call. If the flag is false, the model answers any of these with a 400.

**Turning thinking off returns 400.** Check the type you sent under `capabilities.thinking.types`. The entries `disabled` and `between_tools` are each false exactly when sending that type earns a 400 from the model. Models with no thinking support report `disabled` as true. If the entry is true and the request still fails, the cause lies elsewhere, for example an effort level that the model does not allow with thinking off.

**A web search request is rejected although server tools look supported.** Three explanations are possible:

- `capabilities.server_tools.supported` is true when the model supports either web search or code execution, so code execution alone can make it true. Read `server_tools.web_search` instead.
- `server_tools.web_search` (like `server_tools.code_execution`) is true when at least one version of the tool is supported, and the version you sent may not be among them.
- A supported tool can be rejected for your organization, as happens when an admin has turned web search off.